**Choosing which models answer after a Claude refusal**

You can line up as many models as you like to answer a refused request, and any model is accepted. The choice affects cost: a model that isn't among the permitted fallback models is billed at its normal price and gets no credit. To disable retries, supply zero entries. The SDK provides no default, so the entries are yours to write, each shaped like a `fallbacks` entry. This setting is the fallback list of the Claude SDKs' client-side refusal fallback middleware (beta).